Messages sent to the merchant agent from anthropics/commerce-agents on the Claude Agent SDK go to the model unchanged, and no stray context is picked up along the way. The first holds because `verbatim_prompts` is set and file mentions are disabled. The second holds because the CLI is kept from reading any `CLAUDE.md` in directories above the working directory. Both settings are applied by `make_options` in the `merchant_agent_sdk` package.